**Three hidden parts of dynamic workflows**

Dynamic workflows in Claude Managed Agents (beta) let an agent write a program that runs many agents in session threads, and three parts of that work aren't shown to the client. The first is the workflow's code, although the client can ask the agent for the workflow. The second is the set of tool calls by which the agent starts and manages runs. The third is the result that each thread hands back to the workflow.